**`.claude-plugin/plugin.json`, the plugin manifest**

`.claude-plugin/plugin.json` is the manifest of a Claude plugin. It carries the fields that every Claude surface and Anthropic's directory read:

```json
{
  "name": "expense-reports",
  "displayName": "Expense Reports",
  "version": "1.0.0",
  "description": "File, track, and approve expense reports from a conversation, using your finance system's connector and your company's approval rules.",
  "author": { "name": "Example Corp", "url": "https://example.com" },
  "license": "MIT"
}
```

`version` is the release number people see for the plugin, and it should be raised on every release. `description` is the text people read about the plugin before they install it.